An intern at a logistics company is writing a cleanup script for Claude Managed Agents on Amazon Bedrock. His notes list only the identifiers of the finished threads, the execution threads that run inside a session, and he wonders whether that is enough to build the request.

He needs two values. The beta Archive Session Thread endpoint on Amazon Bedrock has two path parameters, both strings. `session_id` is the unique identifier of the session that owns the thread, and `thread_id` is the unique identifier of the thread being archived. Both go into the URL:

```
POST /anthropic/v1/sessions/sesn_011CZkZAtmR3yMPDzynEDxu7/threads/sthr_011CZkZVWa6oJjw1rgXZpnBt/archive
```

His script should therefore store each thread ID together with its session ID. Every session thread object carries a `session_id` field, so he can save the pair from any thread object he already has.